**Tax-season-organizer skill, year isn't 2025: where are the current figures supposed to come from?**

The skill, part of Anthropic's Small Business plugin, ships with 2025 tax-year figures and gives Claude two permitted routes for another year. If a current-year figure can be fetched from an authoritative place, meaning IRS.gov or a published IRS revenue procedure, Claude is told to use it and to cite where it came from along with the date it was fetched. If that isn't possible, the fallback is asking the business owner. Guessing is never allowed. The skill's stated reason is that "A bracket table invented from memory looks exactly like a real one on the page."